# What Deleting a Telemetry Destination Does in the Claude API

A telemetry destination is a place to which the Claude API sends spans, the units of trace data in its OpenTelemetry export. Each destination has a workspace list, and the workspaces it covers are the ones whose spans it receives. The Delete a Telemetry Destination endpoint removes one destination:

```
DELETE /v1/organizations/telemetry_destinations/{destination_id}
```

The call deletes the destination and its workspace list together.

The effect on data flow is confined to the deleted destination. The API stops sending spans there, but a workspace can be covered by more than one destination, and the others keep receiving its spans. Suppose destinations A and B both cover the same workspace. Once A is deleted, A receives nothing further, while B continues to get that workspace's spans.

Deletion is final. The deleted destination cannot be read, it is not listed, and it cannot be restored.

The API confirms the deletion with a `DeletedTelemetryDestination` object that has two fields. The `type` field is `"telemetry_destination_deleted"`, and `telemetry_destination_id` is a string holding the ID of the destination that was removed, in the form `tdst_...`. A 200 response has this shape:

```json
{
  "telemetry_destination_id": "telemetry_destination_id",
  "type": "telemetry_destination_deleted"
}
```